**OpenTelemetry support in Cowork**

OpenTelemetry support was added by Anthropic as part of its February 24, 2026 update to Cowork and plugins for enterprises. It is aimed at admins, and it lets them track three things across their teams: usage, costs, and tool activity. It was announced alongside other admin features in that release, such as the "Customize" menu for managing plugins, skills, and connectors.